**I've built analytics pipelines for years and I'm curious how an agent handles this job. How is Jess Yan's adoption analytics agent set up, and does it start fresh each run?**

It carries knowledge forward between runs. Jess Yan, product manager for Claude Managed Agents, built the adoption analytics agent on Managed Agents and gave it persistent access to her team's internal databases, along with skills for understanding the data schemas. The agent runs queries to surface interesting outliers and patterns. It also has memory of prior runs, which Yan says lets it "build on prior findings and continuously advance its perspective." It is one of three example agents she lists in "Product development in the agentic era," alongside agents for developer sentiment monitoring and demo building.